**Q: I'm about to build a multi-year comparison of several companies with Claude. Can I assume every company will have the same metrics going back the same distance?**

No. Companies differ in which metrics they report, and some historical data may not be available through the financial integration you have connected to Claude. Confirm availability before you design the analysis. A question such as "What operational metrics does Daloopa have for Spotify?" shows what exists through Daloopa, the integration focused on SEC filings and fundamentals. Checking first saves time, because you avoid building around numbers Claude can't retrieve, and it lets you adjust your approach to fit the data that is actually accessible.